Running a lead agent on one model and its specialists on another takes no team-wide setting in Claude Managed Agents (beta). Every agent works in its own thread, a context-isolated event stream that takes its model from that agent's own config. One engineering team puts the lead on `claude-opus-5-6` and gives `claude-sonnet-5-6` to the concurrency reviewer and the test writer. The choice is made through the `model` argument of each `client.beta.agents.create` call in the Python SDK.

```python
model="claude-opus-5-6"    # in the Engineering lead's create call
model="claude-sonnet-5-6"  # in the Concurrency reviewer's and Test writer's create calls
```